The headers of the Zoom Video SDK for Windows rely on the type `uint32_t` but do not include `<cstdint>` themselves, so the application has to. The line `#include <cstdint>` belongs between `#include <windows.h>` and the first SDK header, for example `#include "zoom_video_sdk_api.h"`. The Build Errors Guide in the Zoom plugin gives this placement as the remedy when the compiler reports:

```
error C2039: 'uint32_t': is not a member of 'std'
```